# Reading a Trace: A Bike-Shop Parts Agent on the Claude API

A repair shop's agent answers questions such as "Which brake pads fit this customer's bike, and are they in stock?" Each model call pays its own time to first token, so we read one trace looking for calls to remove and waits to shorten.

**Calls 1 and 2** fetch the customer's bike record and the shop's supplier list. Every task opens this way, so the application can prefetch both and include them in the first user turn before calling Claude. The remaining calls will carry more input tokens, and the first call may now think before its first output. We compare typical wait, slow tail and, because a mechanic watches the screen, time to first visible output.

**Calls 3 to 7** each check stock for one part. A stock tool that accepts several part IDs, or returns a bigger page, would finish this in fewer calls. Larger results mean more input tokens and a faster-growing context, so we weigh that before choosing the size.

**Call 8** converts inches to millimetres, and **call 9** totals the prices. Neither needs a model. Conversions, lookups by key and arithmetic belong in application code.

**The gaps between calls** are mostly one supplier's slow catalog. Three fixes apply on our side:

- Cache the results of repeated lookups, since the same pads are requested all day.
- Add a timeout to the catalog tool.
- Move the tool off the critical path where the task allows, for example when local stock already answers the question.

Prefetching and larger results alter what Claude reads, so both go through the eval, our scored set of test questions, before release.